**Q: IT reviewer here. nCino Mortgage LO MCP: what protocol, how much integration work, what security?**

The Claude marketplace listing for nCino Mortgage LO MCP, a plugin that lets loan officers manage their nCino Mortgage pipeline from Claude, answers all three points. On protocol, the listing says the plugin is built on the open Model Context Protocol. On integration work, it says the plugin "connects with no custom integration code." On security, it describes the plugin as "Secured with OAuth 2.0 and PKCE, permission-aware, and fully audited." The listing further states that each action runs against the user's existing permissions and is recorded in the audit trail.